**Q: I assumed any method in an MCP task's `inputRequests` works everywhere Claude Code runs. A user in a cloud session had the task cancelled, though.**

Support depends on where the session runs. `inputRequests` is the object your MCP server sends with status `input_required` to ask the client for something. In it, `elicitation/create` reaches a person in interactive Claude Code terminal sessions. `roots/list` is served outside the cloud, and you shouldn't depend on it in cloud sessions or claude.ai chats.

When Claude Code can't serve a request, it asks your server to cancel the task, which fits what your user saw. If a task in a cloud session or chat was cancelled because it asked a question that couldn't be answered there, start it again from an interactive terminal session.